**Which listed entry simply mirrors the session agent's current web rules?**

When the domain lists of a multiagent session change mid-session, an ordinary listed agent still carries the lists from its own definition. One kind of entry has no such separate layer in the Claude Managed Agents beta. It holds no settings for `web_search` or `web_fetch` and uses whatever the session's agent has at the time. That entry, placed in `predefined_agents` under `subagents`, is:

```json
{"type": "self"}
```